**Research preview MCP tunnels and setup repairs**

A research preview MCP tunnel in claude.ai can be identified from its page: it shows a **Beta** badge or **Beta token**, or it has no **Connect tokens** section. The Claude Enterprise setup repair steps, such as running setup again or revoking a certificate authority, apply to such a tunnel only on release 3.0.0 or later. On an earlier release, follow the "Upgrading from research preview" procedure or contact your Anthropic account team.